Eight web apps, a storefront and a merchant app for each of four demos, share one npm workspace in anthropics/commerce-agents. A single `npm ci` installs everything that `examples/package.json` lists: each `*/storefront-web`, each `*/merchant-web`, and the package they have in common. That common package supplies an API client, hooks for sessions and turns, event types (with `protocol.ts` mirroring `commerce_common/streaming.py`), components for the transcript and inspector, primitives, icons, and the `storefront/` and `portal/` frames. Its name is `web-shared`.